The `cwd` parameter of a Claude Code deep link (a URL starting with `claude-cli://open`) gives the absolute path to use as the session's working directory. Claude Code rejects several kinds of value: network paths, UNC paths, paths that contain `..` segments, and paths that contain invisible or bidirectional control characters.